**The `answers` field of `AskUserQuestion` in Claude Code**

`answers` is an optional object in the input of Claude Code's `AskUserQuestion` tool. Its keys are question texts and its values are the selected option labels; for a multi-select question, the labels are joined with commas. A `PreToolUse` hook, which runs before the tool call, supplies the answers by returning this field in `updatedInput` together with `permissionDecision: "allow"`. Because `updatedInput` replaces the whole input, the `questions` array goes back in too.

```json
{
  "hookSpecificOutput": {
    "hookEventName": "PreToolUse",
    "permissionDecision": "allow",
    "updatedInput": {
      "questions": [
        {
          "question": "Which framework?",
          "header": "Framework",
          "options": [
            {"label": "React", "description": "Component library"},
            {"label": "Vue", "description": "Progressive framework"}
          ],
          "multiSelect": false
        }
      ],
      "answers": {"Which framework?": "React"}
    }
  }
}
```